**How to download a report that a Claude Managed Agents session produced (Python SDK)**

Claude Managed Agents is Anthropic's hosted runtime for stateful, tool-using agents. A session is one running instance of an agent inside a container environment. Files the agent saves under `/mnt/session/outputs/` are persisted and can be listed through the Files API, which is a separate beta feature, so filtering by `scope_id` needs the Managed Agents beta header. The steps below follow the data analyst agent in the Claude Cookbook, published April 8, 2026, where `client` is an `Anthropic()` client and `session` is the finished session.

1. List the session's files. The result holds the CSV mounted as input (`sales_data.csv` in the sample) next to whatever the agent wrote, so taking the first entry is unsafe.
2. Select the output by its `filename`.
3. Stop with a clear error if nothing matched. Including the filenames that were found shows at a glance what the agent actually produced.
4. Download by ID and write the bytes to disk.
5. Archive the session, which frees its container.

```python
from pathlib import Path

outputs = client.beta.files.list(scope_id=session.id, betas=["managed-agents-2026-04-01"])

report = next((f for f in outputs.data if f.filename == "report.html"), None)
if report is None:
    raise RuntimeError(f"report.html not found. Files: {[f.filename for f in outputs.data]}")

content = client.beta.files.download(report.id)
Path("report.html").write_bytes(content.read())

client.beta.sessions.archive(session.id)
```

In the sample run the listing showed `report.html` at 53728 bytes and `sales_data.csv` at 2833 bytes. Archiving comes last, once the report is safely on local disk.